**Q: An MCP deprecation SEP went Final a while ago. I assume the twelve-month countdown began that day?**

That assumption starts the clock too early. In SEP-2596 (Final, created 2026-04-17), the Model Context Protocol's "minimum deprecation window" is measured from the release of the specification revision in which the feature is first marked Deprecated. The date on which the deprecation SEP reaches Final does not count.

The window is the number of months a feature MUST remain Deprecated before it is eligible for removal. The deprecation SEP specifies it, and it is at least twelve, so it may be longer. One exception exists: for an active security risk, Core Maintainers can approve a shorter window, which must still leave at least ninety days.